At the end of each month, a finance analyst named Tomás messages the Owner of his company's Claude organization to ask what Claude in Slack has cost so far and which channels account for most of it. He then copies the answers into a spreadsheet.

Claude Tag (Claude in a team's Slack channels, on Team and Enterprise plans) has an Analytics page that answers these questions directly. It sits in claude.ai under Analytics › Claude Tag, and anyone who can view the Analytics dashboard can open it. The page shows spend to date and projected spend, spend by channel, and spend by kind of work.

The Analytics page is read-only, so Tomás can't change anything there. The organization spend limit and the per-channel limits are set by an Owner on the Usage page, under Organization settings › Usage.